Decide first whether the MCP server still needs a vault credential. In self-hosted Claude Managed Agents, that answer determines how an agent's MCP server entry carries its identity token, the short-lived JWT that names the agent. If the token should stand in for the vault credential, add `auth` with `type: agent_token` and an `audience`. If both should arrive, swap `auth` out for `agent_token_header`, as shown here:

```yaml
mcp_servers:
  - type: url
    name: tickets
    url: https://mcp-gateway.example.com/tickets
    agent_token_header:
      audience: https://mcp-gateway.example.com
```